The MCP Apps sandbox is the sandboxed iframe in which a host application runs an MCP App, the interactive HTML interface returned by a Model Context Protocol (MCP) server. It provides strong isolation from the host. The sandbox prevents the app from accessing the parent window's DOM, reading the host's cookies or local storage, navigating the parent page, or executing scripts in the parent context. It is designed to prevent apps from escaping to access the host or user data.